Survey Builder, Jotform's plugin for Claude, includes six named items for handling surveys: `create-survey`, `edit-survey`, `find-surveys`, `share-survey`, `show-survey` and `survey-results`. In that order, they create a new survey, change an existing one, browse or find survey forms, share a link or manage collection, preview one survey, and explore responses.